A nightly report job that calls Claude through Amazon Bedrock ran for months in a container, logging a warning that nobody read. Viktor upgraded the Anthropic Python SDK from `0.x` to v1, and now the job dies with a `ValueError` the moment it creates the client.

The container has no AWS region configured. In `0.x`, `AnthropicBedrock` and `AsyncAnthropicBedrock` logged a warning and fell back to `us-east-1`. In v1 they raise a `ValueError` at construction time. Viktor can pass `aws_region=` or set the `AWS_REGION` environment variable:

```python
client = AnthropicBedrock(aws_region="us-east-1")
```

The SDK resolves the region in this order: the `aws_region=` argument, then the `AWS_REGION` / `AWS_DEFAULT_REGION` environment variables, then the configuration of the boto3 session for the given `aws_profile`. Previously, the profile argument was ignored for region lookup. Viktor picks `us-east-1` to match the region the job had been using.